Site supervisors for a home builder dictate walkthrough notes, and the Java app behind them must produce a list of rooms, each holding a list of defects, with a short explanation attached to the fields. The developer has only seen a schema with a few top-level strings and a boolean.

Structured outputs on the Claude API make a supported model such as `claude-opus-5-6` follow a JSON schema sent with the request, and the Claude Java SDK has a fuller sample of a raw schema. `StructuredOutputsRawExample.java` constructs a nested schema that includes arrays and descriptions. It lives in the `anthropics/anthropic-sdk-java` repository on GitHub, at this path:

```text
anthropic-java-example/src/main/java/com/anthropic/example/StructuredOutputsRawExample.java
```

Nesting adds one duty when adapting the sample. The rule that `additionalProperties` is `false` covers every object, so the room object and the defect object each need it, along with the top level.